**Q: Where can I see why my Claude Code key helper script failed? I need it both interactively and in scripted runs.**

In an interactive session, run `/status`. When the command in your `apiKeyHelper` setting has failed, an `apiKeyHelper` row appears marked `Failing`, with details from the most recent failure such as the exit code and the command's error output. That row goes away after the helper next runs successfully. Versions before v2.1.274 listed only the credential source in `/status`, without the failure.

For non-interactive mode, look at stderr. The specific reason is written there too, on output prefixed with:

```text
apiKeyHelper failed:
```